**A 400 on a message sent while tool calls are waiting**

A 400 response to a `user.message` in Claude Managed Agents, which is in beta, can mean that the session has unanswered tool calls, such as one raised by a thread of a workflow run. The fix is a matter of order: reply to each waiting call, and send the message afterward. Sessions that use async tools can take the message with calls still open. To recognize the situation, check the session's status and stop reason: the refusal applies while the session is `idle` with `requires_action`.